**Why a local exporter shows no turn or bash spans for a Managed Agents session**

An OpenTelemetry exporter in your own process never receives the spans for an agent's turns, its model requests, or prebuilt tools such as bash in Claude Managed Agents. That work happens on Anthropic's infrastructure, where the agent loop runs and tools execute in a container called the environment. The spans that describe it are called API spans, as opposed to SDK spans. To receive them, register your backend's OTLP HTTPS endpoint as a destination in the Console (Claude API only). Span names and attributes may change from version to version, since Claude's OpenTelemetry tracing is a beta feature.